**Q: How do I get Claude Tag out of a single Slack thread? And how do I get it out of the whole channel?**

These are two different actions. For one noisy thread, say so in that thread. Claude Tag replies without a mention in threads it has already joined, until someone quiets the thread, and telling it there does that for that thread alone.

To remove Claude Tag from the channel entirely, run this in the channel:

```
/remove @Claude
```

Quieting the thread suits the case where Claude Tag is still useful elsewhere in the channel, while `/remove @Claude` suits a channel that shouldn't have it at all.